A gap in recorded activity is permanent when it comes from the Compliance API being disabled: whatever was not captured during that period cannot be retrieved afterward. An organization admin can create such a gap in a standalone Claude Console organization, meaning one without a parent organization, as long as it lacks Enterprise Frontier Safeguards. The control that does this is the **Compliance API** toggle.